`local.inventory_fields` lists the optional columns shared by all four S3 Inventory configurations of a customer-held Enterprise Frontier Safeguards (EFS) bucket:

```hcl
inventory_fields = ["Size", "LastModifiedDate", "ETag", "StorageClass", "IsMultipartUploaded", "EncryptionStatus"]
```

Each configuration runs `Daily`, writes `Parquet`, and sets `included_object_versions = "All"`. The destination is the same bucket that is being listed. `anthropic-slab` and `anthropic-media` deliver to the prefix `inventory`, while `anthropic-safeguards-slab` and `anthropic-safeguards-media` deliver to `safeguards-data/inventory`.